An energy consultancy uses Claude Fable models for two jobs, maintaining its simulation code and writing literature surveys, and assumes each new Fable is both cheaper and better.

Anthropic's measurements are more mixed. On its SWE-bench Pro subset at default effort, Claude Fable 5.1 scored about the same as Claude Fable 5 for 43% less per solved task. Claude Fable 5.2 at `high` effort solved more than Fable 5.1 but cost more: over 463 of the subset's problems, 96.3% at $1.39 USD per solved task against 92.4% at $1.17 USD.

Research went the other way. On DeepResearch Bench II, Fable 5.2 cost less per task than Fable 5.1 at each effort level and scored lower.

The consultancy should test each job separately, after checking Fable 5.2's data retention requirements.